**What is the Financial Data Analyst thing in Anthropic's quickstarts repo? Is it a library I import?**

It's an application that you run yourself. The Claude Financial Data Analyst is one of the projects in Anthropic's claude-quickstarts repository on GitHub, where it lives in the `financial-data-analyst` folder. It is built with Next.js and pairs Claude with interactive data visualization, so a user can analyze financial data through a chat interface and see the results as charts. Like the other quickstarts in that collection, it is meant as a foundation for building on the Claude API, which you can extend and customize for your own needs.